**Q: Am I right that being in the Claude marketplace doesn't mean Anthropic vouches for how the Oxford Economics plugin's tools will behave?**

You are right. The Oxford Economics listing in the Claude marketplace carries this warning: "Only use plugins from developers you trust. Anthropic does not control which tools developers make available and cannot verify that they will work as intended or that they won’t change." For the Oxford Economics MCP connector, the listed tools are EconomicAnalysis and EconomicData. Anthropic says it cannot verify that a developer's tools work as intended or that they will stay the same, and the choice of tools on offer is outside its control. The listing leaves it to the user to decide whether the developer is one they trust.